**`max` effort in Claude Code**

`max` is the top of Claude Code's effort scale, which controls how much the model reasons. It is meant for hard problems that you want Claude to work through without you, such as finding security vulnerabilities. The level comes with two cautions: it may show diminishing returns, and it is prone to overthinking. Test `max` on your own tasks before you adopt it broadly. Picking it inside a session applies it to that session only.